**Q: How many references does the clinical-trial-protocol skill expect, and what does it verify about the sample size before wrapping up Step 4?**

Section 11 must include 30-60 references organized by category, according to the Step 4 quality checks of this skill in Anthropic's healthcare plugin. Two checks concern sample size. The calculation must have completed successfully, or else have used the fallback with a disclaimer, and the sample size section must use the actual values from the calculation JSON file, `waypoints/02_sample_size_calculation.json`. The same checklist also requires that Section 10 include all operational subsections. Claude is told to verify these items before finalizing the step.